A release engineer named Tomasz runs Claude Code on a Linux workstation. He has started moving his work into sessions that keep running after he closes the terminal, and he wonders whether anything he relies on will stop working once he opens one of them again.

Those are Claude Code background sessions, managed from agent view (`claude agents`, in research preview). When he attaches to one, meaning he opens its full conversation, commands, keyboard shortcuts and features all work, but there are exceptions he needs to know. A `/ship` or `/steward` watch doesn't start in a background session, so he can't begin one from there. And on Linux, the `/desktop` command isn't available in a background session. The first exception applies to background sessions generally, while the `/desktop` one is specific to Linux.